Rafael, a site reliability engineer, is tracing which component in a chat assistant really contacts GitHub. He searches the application's own code for GitHub API calls and finds none, yet repository data keeps arriving. The assistant uses the Model Context Protocol (MCP), and that explains the gap. The application's server holds an MCP client, which sends a CallToolRequest, a message asking for a specific tool to be run, to an MCP server for GitHub. The MCP server is the component that makes the actual GitHub API call. GitHub responds with the repository data, and that data flows back through the MCP server to the MCP client as a CallToolResult. To follow the outbound request to the external service, Rafael should look at the MCP server and not at the client.